A finance manager, Adaeze, files a bug: the background notes she wrote for the company's agent give a rounded monthly spend, but the agent answered with different figures taken from a spreadsheet export in the same folder.

This is expected in the Claude Agent SDK. `CLAUDE.md`, the agent's persistent instructions file, supplies context and guidance rather than hard constraints on data sources. The Claude Cookbook tutorial "The chief of staff agent" (September 12, 2025), which runs `claude-opus-5-5`, explains that when `CLAUDE.md` and detailed files such as CSVs both exist, the agent may read the more granular files for precision. In its example, `CLAUDE.md` says about $500K burn and 20 months of runway, while the CSV shows $525K gross and $235K net burn. The tutorial calls this desirable in production, where agents should find the best data source. Explicit prompt instructions steer the agent back to the summary.